**Q: Our staff are already signed in through SSO. I'd rather not build token management just to connect Claude to our tools. Which connector type lets me lean on those sessions?**

An MCP Bundle (MCPB) does. That is a local MCP server packaged as a `.mcpb` file for Claude Desktop, and it is the option to choose over a remote connector when you need authentication through existing SSO and browser sessions with no token management. An MCPB requires no OAuth.

Two other control-related needs favor MCPB as well: full control over authentication, authorization, and audit logs, and organization-level admin controls such as custom uploads and allowlists. A remote connector, which runs on your servers via HTTPS, is the fit for OAuth flows with server-side token management.